Finding `computer-use-2025-01-24` or `computer-use-2025-11-24` in an existing codebase means it sends one of the two beta headers listed for Claude's computer use tool. The tool's earlier versions are `computer_20250124` and `computer_20251124`, and a migration path exists from both. Check the model first, since some, such as Claude Opus 4.7, support only `computer_20251124`. The destination of the migration is a toolset that runs without a beta header, `computer_toolset_20260801`.